**`text_delta` events in the Claude Agent SDK**

`text_delta` is the delta type that holds the actual text chunks of a streamed response in the Claude Agent SDK. It is reachable only with partial messages enabled, and it sits three checks deep. Code first tells a `StreamEvent` apart from the other message types. It then reads the `event` field and checks that its `type` is `content_block_delta`. Finally it confirms that `delta.type` is `text_delta`. In Python:

```python
if isinstance(message, StreamEvent):
    event = message.event
    if event.get("type") == "content_block_delta":
        delta = event.get("delta", {})
        if delta.get("type") == "text_delta":
            print(delta.get("text", ""), end="", flush=True)
```